**Q: I'm joining the team that administers our campus's Claude for Education organization. I assumed audit logging and data exports would be running from day one. Is that right?**

That assumption is mistaken. Claude for Education ships with three capabilities turned off by default:

- Primary Owner Data Exports
- Audit Log
- Thumbs Feedback

The Primary Owner named in the first item is the role your university's organization designates to manage Claude for Education accounts and their associated data. Having these three disabled is Anthropic's default approach for Claude for Education. Anthropic recognizes that universities may have legitimate needs to access data, and in those situations the Primary Owner contacts Anthropic support to request access and have it enabled.